**Q: Do I have to wrap `state` in an object when updating compliance settings, or will a plain string do?**

Either works. The Claude API's beta endpoint `POST /v1/organizations/compliance_settings` accepts two spellings of the `state` body parameter. The object form is `{"type": "enabled"}` or `{"type": "disabled"}`:

```json
{"state": {"type": "enabled"}}
```

The string shorthand is `"enabled"` or `"disabled"`:

```json
{"state": "enabled"}
```

The flexibility applies only to the request. The response always returns the canonical object form, whichever spelling you sent. Code that checks whether the Compliance API is on should therefore read the `type` inside `state` and shouldn't compare `state` itself with a string.